**Sending an event right after a Bedrock session is created**

An event can be delivered to a Claude Managed Agents session on Amazon Bedrock immediately after that session is created. Such an event is written in the shape of `BetaManagedAgentsBedrockUserMessageEventParams`, the one form allowed for it. The beta API's name for this immediately-after-creation event type is `BetaManagedAgentsBedrockSessionInitialEventParams`.

```
BetaManagedAgentsBedrockSessionInitialEventParams = BetaManagedAgentsBedrockUserMessageEventParams
```